**Q: Why does Anthropic suggest creating a brand-new workspace for CMEK? Seems like extra work.**

A new workspace removes the waiting period. On Claude Platform and Claude Platform on AWS, a customer-managed encryption key (CMEK) attached to a workspace before that workspace's first request takes effect with that very request. Since your key protects only data written after it takes effect, the workspace is covered from the start. A workspace already in use behaves differently: the key can take up to a day to take effect, and data written in the meantime stays under Anthropic's key. The order to follow is create the workspace, attach the key, then send the first request.